**Keeping a Claude Code hook idle until it is switched on**

A plugin author sometimes wants a Claude Code hook that does nothing unless explicitly enabled. One way to get this is to have the hook script look for a flag file first and leave immediately with `exit 0` when the file is absent:

```bash
FLAG_FILE="$CLAUDE_PROJECT_DIR/.enable-security-scan"
if [ ! -f "$FLAG_FILE" ]; then
  # Quick exit when disabled
  exit 0
fi
```

Only when the flag file exists does the rest of the script execute. The plugin-dev toolkit's hook-development skill, published in Anthropic's claude-plugins-official repository on GitHub, lists this technique as Pattern 9 and names it "Temporarily Active Hooks".